**Q: I stepped away for a while and now Claude Desktop wants me to sign in again. We're on Claude for Government. Is something broken, and did I lose my chats?**

That is expected behavior, and your chats stay on your computer. In Claude Desktop connected to Claude for Government, a session ends after a period of inactivity. Your agency sets how long that period is. When it passes, the app asks you to sign in again.

Select the **Sign in again** button, and your browser opens. Finish signing in there, and the app reconnects.